It is Rafael's first week on a team that builds agents for a travel company. Before writing any application code, he wants one terminal command that shows him which agent sessions exist.

The simplest List Sessions call on the Claude API does this. List Sessions belongs to the Managed Agents beta and lives at `GET /v1/sessions`. The basic request needs no query parameters and no body:

```bash
curl https://api.anthropic.com/v1/sessions \
    -H 'anthropic-version: 2026-10-21' \
    -H 'anthropic-beta: managed-agents-2026-04-01' \
    -H "Authorization: Bearer $ANTHROPIC_API_KEY"
```

Three headers go with it. `anthropic-version` carries the API version `2026-10-21`, `anthropic-beta` names the beta `managed-agents-2026-04-01`, and `Authorization` sends his key from the `ANTHROPIC_API_KEY` environment variable as a bearer token. A 200 response holds the sessions in its `data` array, newest first, with archived ones excluded.